**Troubleshooting: target shapes and missing members on a photo-contest entry page**

The symptoms below come up when an application runs the Claude API's browser use tool, `browser_toolset_20260801`, through its own executor (the code that performs each member call). A `RefTarget` is an element reference, and a `CoordinateTarget` is a viewport position.

**The category select can't be set from a screen position.** `form_input` requires a `RefTarget`. Get a reference from `read_page` or `find`, then pass the option's value or its visible text. A checkbox needs a `boolean`, and the member's `value` accepts only a `string`, `number`, or `boolean`, which it sets directly.

**Reordering thumbnails fails when given references.** The rule is reversed here. `left_click_drag` takes a `from` coordinate and a `target` coordinate, and `left_mouse_down`, `left_mouse_up`, and `mouse_move` also work with coordinates only.

**No member is offered for attaching the photo.** `file_upload` is disabled by default. Enable it only when the task needs it:

```json
{
  "type": "browser_toolset_20260801",
  "configs": {
    "file_upload": { "enabled": true }
  }
}
```

**An upload call names the element but no files.** Besides the `RefTarget` for the file-input element, the call must include `paths` (files on the executor's filesystem), `document_ids` (documents your application staged), or both. The API doesn't enforce this, so validate it in the executor.

**A call names `javascript_exec`, which you never enabled.** A disabled member is removed from the definition Claude receives, but a call to it can still arrive, and the executor should answer with an error result. When enabled, this member runs `text` as JavaScript in the page context and returns the last expression's value as text. Keep it disabled unless it is needed.